**What's the default if I never set `prefix_mismatch_behavior`?**

There's no single default. On the Claude API, when the beta setting `thinking.block_binding.prefix_mismatch_behavior` is absent or `null`, the model you send the request to decides the result of a failed prefix check (a thinking block whose preceding `system`, `tools`, or messages changed). Claude Fable 5.2, Claude Mythos 5.2, Claude Mythos 5.1, Claude Opus 5.6, and Claude Sonnet 5.6 return a 400 error. Claude Fable 5.1, Claude Opus 5.5, Claude Sonnet 5.5, and Claude Haiku 5.5 may return a 400 error or let the failing blocks through and bill them. The Message Batches API is an exception: items that leave the setting unset get no error, and the API can drop the failing blocks.